The Usage page of the Claude Console, at platform.claude.com/spending/api-usage, is where an organization monitors its Claude API rate limit usage. It provides token and request charts, and alongside them two separate rate limit charts. Each of those two charts visualizes several metrics for a given rate limit, for example for each model. They show how much headroom is left to grow, when usage might be peaking, which rate limits are worth requesting, and how to improve caching rates.